**Knowing whose code you are about to run**

Two questions help establish who stands behind a package before it executes on your laptop. Can the package be traced to a source repository with an actual person or organization maintaining it? Does the repository's history look recent and believable? Lookalike repositories and abandoned projects taken over by a new publisher are known ways for malicious code to spread. Asking these questions is the step called identifying the publisher, and it belongs before the installation of any local Model Context Protocol (MCP) server.